Aiko maintains a tutoring app. Her grammar agent writes replies, but the main agent rewords them before students see them, and she is unsure how to record that or how to size its prompt without running a tokenizer.

The inventory file in Anthropic's single-agent-loop-kit, which holds one row per agent, defines these cells. `talks_to_user` is `yes` only if the agent's words reach the user without another agent rewriting them, so her grammar agent does not qualify. `returns` is `free_text` or `structured`. `invoked_by` takes one of four values:

- `handoff`: it takes over the conversation
- `tool_call`: it returns to the caller
- `pipeline`: it has a fixed position in a sequence
- `entry`: it is the router or main agent

For prompt size, rough tokens are enough: characters divided by four.